**Q: I'm new to this and assumed that connecting Evernote to Claude is read-only, so it can look at my notes but never change them. Have I got that right?**

No, it writes as well as reads. The Evernote plugin's listing in the Claude marketplace describes what the Evernote MCP server, the connector between your Evernote account and your AI tools, can do with real notes. On the reading side, it fetches a note's full content, tags and attachments. On the writing side, it creates new notes in the right notebook and updates titles and bodies. It can also restore anything that ends up in the trash, so a trashed note can be brought back.